To learn whether all the thinking blocks you replayed to the Claude API passed the preserved-thinking check, look for an empty array. A clean request, with no block dropped and none failing, produces this in the response body:

```json
{"input_transformations": []}
```

If blocks were affected, each one gets its own entry, typed either `thinking_mismatch_allowed` or `thinking_dropped`. The array is the `input_transformations` field, which thinking-capable models return when the request sends the beta header `thinking-binding-controls-2026-08-01`.